A self-hosted sandbox worker on Claude Platform on AWS needs permission to poll for environment work items and then acknowledge, heartbeat, stop, and post results on them. It polls with `GET /v1/environments/{id}/work/poll`. It sends `POST` requests to `/v1/environments/{id}/work/{work_id}` and to the `/ack`, `/heartbeat`, and `/stop` paths beneath that work item. One AWS IAM action covers those five routes, so the worker's policy needs `aws-external-anthropic:ProcessEnvironmentWork` to call them.